A data analyst runs a survey-summarizing script on a laptop, reaching Claude through Amazon Bedrock with a named AWS profile. That profile's configuration already includes a region. Upgrading to the `anthropic` Python SDK 1.x, where the Bedrock client requires a region, the analyst considers copying the region into the code as well.

Duplication is not needed. In 1.x the profile passed as `aws_profile` is honoured for region lookup, so a profile with a configured region meets the requirement:

```python
client = AnthropicBedrock(aws_profile="survey-analysis")
```

This applies to `AsyncAnthropicBedrock` too. The profile sits last in the lookup order, after the `aws_region=` argument and the `AWS_REGION` / `AWS_DEFAULT_REGION` environment variables, so a region in the shell environment takes priority over it. If the profile lacks a region and nothing else provides one, construction raises `ValueError`.